**Rollout checklist: putting permission policies on Managed Agents custom tools**

Use this list before shipping a Claude Managed Agents agent whose custom tools (tools that your application runs) carry a `permission_policy`.

- [ ] **Upgrade the SDK first if an SDK component serves the tool.** This applies when the SDKs' session tool runner or environment worker executes the calls. Move to the latest SDK before setting `auto` or `always_ask`, because an older release can run every call, including one that was denied. The latest release holds an `ask` until your code sends the matching `user.tool_confirmation`. The types for the new fields also arrive with that release.

- [ ] **Confirm that the client reads `evaluated_permission`.** This field on each `agent.custom_tool_use` event tells the client whether it may run the call. `auto` is the recommended policy for a new custom tool whose client checks the field before running anything.

- [ ] **Mark the exceptions `always_ask`.** Choose it where a person must approve, where you can't undo the tool's effects, or where end-user text relayed to the agent should not be enough to make the tool run.

- [ ] **Check the platform.** On Amazon Bedrock and on a self-hosted Claude Managed Agents server, at least one of the agent's custom tools needs an explicit `permission_policy`. If none has one, that agent's `agent.custom_tool_use` events arrive with no `evaluated_permission` to check.

- [ ] **Audit every code path that updates the agent's tools.** An update replaces `tools`. If it sends a custom tool without `permission_policy`, the policy falls back to the default, `always_allow`, and nothing warns you. Include the policy each time the tool is sent.